"It's only hashes, so any key should do," says a contractor wiring up a log checker for a museum audio-guide company. He expects the cryptographic endpoints to need less access than the feed of events itself.

The Access Transparency transparency log (beta) serves more than hashes. Its entry bundles, fetched with `GET /v1/compliance/transparency_log/tile/entries/{index}`, hold event plaintext: the canonical bytes of each Access Transparency event, meaning the exact serialized form that makes up the event's entry in the log. Whoever downloads a bundle can read the events in it.

For that reason the whole transparency log surface requires the Activity Feed's scope. The requirement applies to hash tiles and proof endpoints as well as bundles. The contractor should use the same Compliance API key and scope that the company uses for the Activity Feed at `GET /v1/compliance/activities`, sent in the `x-api-key` header.